To start a search for guidance on one particular web feature or use case on purpose, without relying on automatic activation, a user of a coding agent can enter this command:

```
/modern-web-guidance
```

The command belongs to Modern Web Guidance, the Claude marketplace plugin that embeds up-to-date web platform expertise in the agent's context.